**`gcloud` login is fine for humans. What are the non-interactive options for deployed code calling Claude Models on Google Cloud (Anthropic managed)? We already use impersonation elsewhere.**

Impersonation carries over. The platform's SDK clients, which are in beta, take their Google access token from Application Default Credentials, so these routes all work:

- **Attached service account:** code running on Google Cloud authenticates as the service account attached to it.
- **Key file:** set `GOOGLE_APPLICATION_CREDENTIALS` to use one.
- **Service account impersonation:** it goes through Application Default Credentials.
- **Google's Workload Identity Federation:** it goes through them as well. This is Google's feature, distinct from Anthropic's own Workload Identity Federation.

Whichever route you pick, the identity that ends up making the calls needs `roles/claude.user` on the project.